**Joining a Zoom Video SDK session from C# on Windows**

To get a C# application into a Zoom Video SDK session on Windows, three steps follow the `using` line: construct a manager object, initialize it, and join with four string arguments. In the quick start given by the Zoom plugin's video-sdk/windows skill (anthropics/knowledge-work-plugins), those strings are stand-in values: `"my-session"`, `"jwt-token"`, `"User Name"` and an empty string. The object that carries out all three steps is a `ZoomSDKManager`.

```csharp
using ZoomVideoSDK;

var sdkManager = new ZoomSDKManager();
sdkManager.Initialize();
sdkManager.JoinSession("my-session", "jwt-token", "User Name", "");
```